A developer of a grant-writing tool asks the agent, at the end of each draft, to check its own proposal against the funder's requirements. He would prefer a reviewer that sits outside the conversation in which the draft was written.

An outcome in Claude Managed Agents (beta) supplies one. An outcome is a task plus a rubric, meaning explicit criteria for the finished artifact, sent to a session as a `user.define_outcome` event. Scoring is done by a separate grader, which has an independent context window of its own.

The grader scores every iteration of the proposal against the rubric. It then feeds the gaps back to the agent criterion by criterion, so the agent learns which requirements are still unmet and revises toward them. The developer writes the funder's requirements into the rubric and drops the self-check prompt.